Manual controls in claude.ai Security posture are those whose setting Anthropic cannot read, so a person decides their result. With no attestation (a person's recorded statement about the control) in effect, a manual control is Not attested, written `not_attested`. Automatic controls differ: lacking an attestation in effect, they take their result from the check that compares the current value with the recommended value.